Between site visits, a construction project manager named Henrik records voice memos in his truck and jots fragments into a notes app. He also has a transcript of Monday's planning meeting. The client wants a short presentation and a written status report, and he dreads assembling both from that clutter.

Claude Cowork can produce both deliverables. It creates slide decks from rough notes or meeting transcripts, and it turns messy inputs such as voice memos and scattered notes into polished documents. Cowork is the part of Claude that executes multi-step tasks on a person's behalf, and it requires a paid plan: Pro, Max, Ultra, Team, or Enterprise.

Henrik gives Cowork his materials and asks for a slide deck built from the meeting transcript and a status report built from the memos and notes. Grouping this related work into one task helps with usage limits.